Firms handling privileged content typically write policies that define which matters and document types may be processed. Those policies sit alongside three measures that Anthropic cites: custom retention on Enterprise plans, no training on customer data, and Claude Cowork connectors that follow the access controls a firm has already set in its document management or matter management system. In the Claude for legal adoption roadmap, Anthropic groups these under access control and data handling, its stated basis for protecting attorney-client privilege.